There is no create step and no delete step for a user profile's key and bucket settings for Claude on Google Cloud's Agent Platform. Each profile in the Claude API already comes with a single object for them, which a caller can only read or update. That object is the beta `BetaGoogleManagedDataControls`, recognizable in a response by this field:

```json
"type": "google_managed_data_controls"
```